Two leaks, neither involving a rate value, are recorded in the `secret-config.md` file of Anthropic's Claude for Manufacturing plugin. In the first, a note told a customer which margin rule priced the job and revealed that another, named customer had a different rule. In the second, competitors of the plant's incumbent supplier were sent that supplier's unit price and PO number. The documents involved were a customer quote and a supplier RFQ package, the only two outputs of the plugin that go outside the plant.